**Q: Made an animation with Claude Motion yesterday, closed the chat. Where did it go?**

Look in the **Artifacts** tab. Claude Motion, the beta feature on Team and Enterprise plans that turns your content into short animations, saves every animation you create there. Each animation is an artifact made from the Motion template, and the Artifacts tab holds it whether you began by asking in a chat or by choosing a Motion template. Once you find yesterday's animation, you can open it and click "Share" to share it, or click "Export" and choose MP4 to download it.